Anthropic's autonomy block, a system prompt addition for Claude Fable 5.1, contains a self-check that starts "Before ending your turn, check your last paragraph." If that paragraph turns out to be a plan, an analysis, a question, a list of next steps, or a promise about work not yet done, the model is to do the work right then with tool calls. Retrying after errors and collecting missing information count as part of it. A long context or session is no reason to stop. Only task completion, or a need for input that only the user can give, ends the turn.